`MaxTokens` in `anthropic.MessageNewParams` should not be set to a large value on a non-streaming request in the Anthropic Go SDK. The risk comes from the network: some networks drop connections that have been idle for a certain period. The request can then fail or time out, and no response from Anthropic arrives. For longer-running requests, consider the streaming Messages API, which the Go SDK exposes as `client.Messages.NewStreaming()`.